**Glossary for the Anthropic CLI (`ant`)**

These terms come up when driving the Claude API from a shell with `ant`.

**Action.** The verb in a command, such as `list`, `retrieve` or `create`. It follows the resource in the form `ant <resource>[:<subresource>] <action> [flags]`.

**`auto`.** The default value of the global `--format` flag, which yields indented JSON. The other accepted values are `json`, `jsonl`, `yaml`, `pretty`, `raw` and `explore`.

**Auto-pagination.** The CLI's habit of fetching successive pages from a list endpoint without being asked for each one.

**`explore`.** The `--format` value that opens an interactive terminal UI. List and retrieve commands open it at a terminal when `--format` is left out, as does `stream` before `ant` 2.17.0.

**Page size.** The number of items the server returns per page of a list, set with `--limit`. It does not bound the final count.

**Result cap.** The ceiling on items returned across all pages, set with the global `--max-items` flag.

**Subresource.** An optional part joined to a resource by a colon. In `ant beta:sessions:events list --session-id session_01...`, `events` is the subresource under the beta resource `sessions`, and `list` is the action.

**Work queue.** The queue belonging to a self-hosted environment (beta). Two command groups drive and monitor it: `ant beta:worker`, whose actions are `poll` and `run`, and `ant beta:environments:work`, whose actions are `stats` and `stop`. The second name is another case of a subresource, with `work` attached to `environments`.